A developer who wants to train Claude further on extra data will find that the Claude API does not provide this at present. The process in question is fine-tuning, and the route for anyone interested in it is a conversation with their contact at Anthropic. The Claude that developers reach through the API has been fine-tuned into a helpful assistant already, which sets it apart from a bare language model.